# One sentence, four situations: `Local session not found.`

The Claude Compliance API calls a session *local* when it ran on a user's machine and *remote* when it ran in the cloud. Two endpoints read a single local session: `GET /v1/compliance/apps/sessions/local/{session_id}` for its details and `GET /v1/compliance/apps/sessions/local/{session_id}/messages` for its transcript. If either one cannot serve a well-formed ID, it answers with status 404, the type `not_found_error` and this message:

```text
Local session not found.
```

Four situations lead to that reply, and the reply does not say which one applies.

1. **No such session.** The ID was never assigned to a session.
2. **Out of the key's reach.** The session sits in an organization that the calling key cannot read. IDs belonging to a different parent organization fall in this group. Remote sessions follow the same rule under their own wording, `Remote session not found.`
3. **Zero data retention.** While zero data retention is in effect for the session, both endpoints treat it exactly as they treat a session that never existed.
4. **Expired content.** Every piece of the session's activity has become older than the retention period. The period that counts is the one applying to the organization that ran the session.

None of the four is a startup delay. A remote session can sit in a provisioning status called `pending`, and its messages endpoint returns 404 until the session starts, so waiting can cure that particular remote error. Local sessions have no `pending` state, which leaves `Local session not found.` without a transient form.

A client that receives this message can therefore conclude only that the session is unreadable with this key. It cannot conclude from the response alone that the ID was mistyped, that the session expired, or that it belongs elsewhere.